`"failed"` is an example of a generic error message, and it serves poorly as the `content` of a Claude API `tool_result` block, the block that returns a client tool's outcome. It tells Claude neither the cause nor the next step, so Claude has to guess. An instructive message supplies both, which gives Claude the context to recover or adapt:

```json
{
  "type": "tool_result",
  "tool_use_id": "toolu_01A09q90qw90lq917835lq9",
  "content": "Rate limit exceeded. Retry after 60 seconds.",
  "is_error": true
}
```